**Q: I'm new to this. Should I ask Claude to run the egress check script inside a session on one of our self-hosted runners?**

No. Run it yourself, outside any session. The egress check script, saved as `egress-check.sh`, tests the egress rule that limits what self-hosted Claude Code runners can reach when they use the self-hosted Agent Proxy (public beta). It belongs on a throwaway container or VM started from the runner image under that same rule, and you run it from your own shell as the runner's user.

The script checks two things: that the Agent Proxy answers, and that other paths out of the runner are blocked, such as DNS, outside hosts, and cloud metadata.